`ZoomMtg.init()`, the setup call of the Zoom Meeting SDK Web Client View (a full-page Zoom meeting embedded in a web app), accepts seven boolean feature toggles that start out `true`. According to the `zoom-meeting-sdk-web-client-view` skill in the Zoom plugin for Claude, they are `isSupportAV` for audio/video, `isSupportChat` for in-meeting chat, `isSupportQA` for webinar Q&A, `isSupportCC` for closed captions, `isSupportPolling` for polling, `isSupportBreakout` for breakout rooms and `isSupportNonverbal` for nonverbal feedback.

```javascript
ZoomMtg.init({
  leaveUrl: '/meeting-ended',
  isSupportChat: true,
  isSupportPolling: true
});
```